A long-running worker that calls Claude can outlive any single short-lived access token. Its code needs no refresh logic, because a new exchange runs before the current token expires and every request carries the token automatically. The client is built without an API key. Only someone troubleshooting, or coding in a language that lacks SDK support, has a reason to work with the raw HTTP exchange, whose response format follows RFC 6749 §5.1. In all other cases the Anthropic SDK runs this loop for Workload Identity Federation.